**Finding out when a file on the Claude API expires**

Some files on the Claude API have a moment after which they are expired and no longer available for download, while others never expire. When an upload specified `expires_in_seconds`, that moment is the upload time with those seconds added: a value of 3600 puts it one hour after upload. The List Files endpoint (`GET /v1/files`) reports it per file in the FileMetadata field `expires_at`, formatted as an RFC 3339 datetime. Files without an expiry carry null in that field.